Control over plugin access survives an outage of a customer-managed encryption key. Say a Claude Enterprise organization wants to roll a plugin back but cannot, because served-version changes fail with `400` while the key is unavailable, as do uploads and archive downloads. It can still adjust who is able to use that organization-owned plugin, for the whole organization or for one group, or remove an existing setting. The Plugins API resource that allows this is installation settings, which continue to work normally without the key.